**Sizing an expiry for a two-week workshop: a Go calculation**

A coding workshop runs for 14 days, and its helper app asks Claude questions about one handout, `report.pdf`. The organizer uploads the handout to the Claude Files API two days before the first session and wants it to expire afterward.

The first guess is 14 days, or 1,209,600 seconds. It is too short, because `ExpiresInSeconds` counts from the upload. The file would expire two days before the workshop ends, and from then on every message that references it would fail. Two days of lead time, 14 days of sessions and one spare day make 17 days, which is 1,468,800 seconds. That whole number sits inside the permitted span of 3,600 seconds (1 hour) to 7,776,000 seconds (90 days).

With Go SDK 1.65.0 or later and no beta header, the upload opens the file, checks the error, defers the close, uploads and checks again:

```go
report, err := os.Open("report.pdf")
if err != nil {
    log.Fatal(err)
}
defer report.Close()

temporary, err := client.Files.Upload(ctx, anthropic.FileUploadParams{
    File:             anthropic.File(report, "report.pdf", "application/pdf"),
    ExpiresInSeconds: anthropic.Int(1468800),
})
if err != nil {
    log.Fatal(err)
}
fmt.Println(temporary.ID, temporary.ExpiresAt)
```

The app stores `temporary.ID` and uses it as the `file_id` in later message requests. The spare day matters because the expiry cannot be changed later.

This expiry tells the organizer when the ID stops working in messages. It is no guarantee of deletion; the File expiration section of `https://platform.claude.com/docs/en/build-with-claude/files.md` should be read before expiry is relied on for data handling.